`created_at.gte` and `created_at.gt` set a lower bound on creation time for the Compliance API's `GET /v1/compliance/apps/sessions/remote`, and they need care when polling. A remote session (a Cowork session in an Anthropic-managed cloud environment) can join the list some time after its `created_at`, behind sessions that were already returned. Start each window well before the previous poll began and deduplicate the results by `id`. Even an overlap does not cover every such session, so omit the time filters to list those too.